# Practice exercises: matching agents, models, servers and commands in Claude Code hooks

In Claude Code, a hook is a shell command tied to a lifecycle event, and its `matcher` is compared with a field that differs by event. For each request, name the event and a matcher.

1. Run a script when an `Explore` subagent starts, and another when it stops.
2. React after the session switches to `claude-opus-5`.
3. Check a switch beforehand whenever the target model's name contains "opus".
4. Run a hook for elicitation from one configured MCP server.
5. Run a hook for one of your own skills or commands.
6. Act before compaction, but only when it was triggered automatically.

## Answers

1. `SubagentStart` and `SubagentStop` with `Explore`. Both filter on agent type, and the other values are `general-purpose`, `Plan` and custom agent names.
2. `PostModelSwitch` with `claude-opus-5`. The matcher sees the canonical name of the model being switched to. To cover two models, write `claude-opus-4-6|claude-opus-5`.
3. `PreModelSwitch` with `.*opus.*`. It filters on the same field as `PostModelSwitch`.
4. `Elicitation` with that server's name. `ElicitationResult` takes the same values, which are your configured MCP server names.
5. `UserPromptExpansion` with the skill or command name, since this event filters on command name.
6. `PreCompact` with `auto`. `PreCompact` and `PostCompact` filter on what triggered compaction, and the other value is `manual`.